# Messages and events for the breakout room admin in the Zoom Windows Meeting SDK

In the Zoom Windows Meeting SDK, the Admin role manages running breakout rooms ("BO" in the interface names) through two interfaces. `IBOAdmin` holds the actions, and `IBOAdminEvent` delivers notifications back to the application. The breakout rooms example in the Zoom plugin, published in Anthropic's knowledge-work-plugins repository, uses both.

To reach every room at once, the admin calls `IBOAdmin::BroadcastMessage(message)`. Its bool return value indicates whether the call succeeded.

Traffic in the other direction arrives through three callbacks in the example's listener. `onHelpRequestReceived` carries the ID of a user who asked for help, and the admin can respond by joining that user's room with `JoinBOByUserRequest` or by dismissing the request with `IgnoreUserHelpRequest`. `onStartBOError` supplies a `BOControllerError` code for errors in starting the rooms. `onBOEndTimerUpdated` reports how many seconds remain.

```cpp
class BOAdminEventListener : public IBOAdminEvent {
public:
    void onHelpRequestReceived(const zchar_t* strUserID) override {
        m_admin->JoinBOByUserRequest(strUserID);
        // m_admin->IgnoreUserHelpRequest(strUserID);
    }

    void onStartBOError(BOControllerError errCode) override {
        std::cerr << "[BO] Start error: " << errCode << std::endl;
    }

    void onBOEndTimerUpdated(int remaining, bool isTimesUpNotice) override {
        std::cout << "[BO] Timer: " << remaining << " seconds remaining" << std::endl;
    }

    void SetAdmin(IBOAdmin* admin) { m_admin = admin; }

private:
    IBOAdmin* m_admin = nullptr;
};
```

The timer itself is defined by the Creator role in the `BOOption` settings struct, and the units differ. `timerDuration` is in minutes (the example's 15 means 15 minutes), whereas `remaining` is in seconds. `IsBOTimerEnabled` switches the timer on, `IsTimerAutoStopBOEnabled` closes the rooms when it ends, and `countdown` sets the warning before closing, such as `BOStopCountdown_Seconds_60` for 60 seconds.